An event from March 2026 falls after the period that Claude Opus 4.7 knows best, even though the model was released later, on April 16, 2026. The date through which its knowledge is most extensive and reliable, called the reliable knowledge cutoff, is January 2026. The training data cutoff of `claude-opus-4-7` is a separate specification, and it lands in that same month.